**I ran `claude doctor` and it complained: `Sandbox network domain entries have unreliable spellings`. Do I need to work out what's wrong by hand?**

You don't have to. Along with that message, `claude doctor` prints a fix, and the right response is to apply the fix it gives you. The report concerns how entries are written in Claude Code's sandbox network domain settings, such as `sandbox.network.allowedDomains`, the list of hosts that sandboxed commands may reach without a prompt.

For reference while you edit, each entry is a domain, a wildcard pattern such as `*.example.com`, or an IP literal, with an optional `:port` suffix. IPv6 literals go in brackets, as in `"[::1]"` or `"[::1]:443"`.